The Anthropic Terraform provider is licensed under the Apache License, Version 2.0, except for files whose header names another license. Its README identifies two such groups. Files with HashiCorp's copyright header are licensed under the Mozilla Public License 2.0. Files with the Go Authors' copyright notice contain code adapted from the Go standard library, which is under a BSD 3-Clause license.